Managed authorization is the setting through which an admin turns on Enterprise-managed auth for a Claude connector on a Team or Enterprise plan. The admin opens Organization settings > Connectors, selects the connector, and clicks "Set up" next to Managed authorization on the Configuration tab. Three steps follow: Connect, where an Identity source is chosen, then Roles, then Scopes. Clicking "Save & turn on" finishes the setup.